**Paging through SOQL results in Salesforce**

Between 200 and 2000 is the range accepted for the page size of a Salesforce SOQL query over REST, set through a request header:

```
Sforce-Query-Options: batchSize=N
```

Each response holds `totalSize`, `done` and `records[]`, with an optional `nextRecordsUrl`. Because `nextRecordsUrl` is already a full path, it is requested exactly as returned, and `GET /query/{queryLocator}` is the other way to get the next page. The call that starts the sequence takes the SOQL text in its `q` parameter and is `GET /query`, as documented in the salesforce plugin of Anthropic's claude-tag-plugins repository.